# How to plan upgrades when you use dateless Claude model IDs

An application that calls `claude-opus-4-7` on the Claude API will not move to Claude Opus 4.8 by itself. IDs from the Claude 4.6 generation and later have no date, yet each is the canonical ID of a single release and maps to one fixed snapshot. They are neither aliases nor evergreen pointers to the latest or best-performing version. Upgrading is therefore a change that you make.

1. **Expect a new ID for every update.** Anthropic does not alter the weights or configuration behind an existing model ID. An updated version ships under its own new ID.

2. **Write the target ID in the right shape.** The format is `claude-{name}-{major}[-{minor}]`. A release with a minor version includes that segment, as in `claude-opus-4-8`. A major-version release omits it: Claude Opus 5 is `claude-opus-5` and Claude Sonnet 5 is `claude-sonnet-5`.

3. **Edit the string deliberately.** If the ID lives in one constant, here in Python, the upgrade is a one-line diff:

   ```diff
   - MODEL_ID = "claude-opus-4-7"
   + MODEL_ID = "claude-opus-4-8"
   ```

4. **Track retirement for each ID you use.** Every model ID, dated or dateless, has a deprecation and retirement schedule of its own. The schedule for `claude-opus-4-7` is distinct from the one for `claude-opus-4-8`, so a service that calls both has two schedules to follow.

A short ID such as `claude-opus-5` follows the same rules as the longer ones. The missing minor segment marks it as a major-version release, and it still names one fixed snapshot.